Agent Skills, the folders of instructions, scripts and resources that extend Claude through the Claude API, run inside the code execution container. That container places two limits on what a Skill can do. It has no network access, so a Skill's scripts cannot make external API calls. It also allows no package installation at runtime, so a Skill can use only the packages that come pre-installed.